Claude Haiku 5.5, with the model ID `claude-haiku-5-5`, is a good fit for support ticket routing. Among current Claude models it is both the fastest and the most cost-effective. Run at `low` effort, it handles simple requests that arrive in high volume, and classification is one such request. In the Anthropic Python SDK, both choices are arguments to `client.messages.create`:

```python
message = client.messages.create(
    model="claude-haiku-5-5",
    max_tokens=2048,
    output_config={"effort": "low"},
    messages=[{"role": "user", "content": classification_prompt}],
)
```